**Reference Sheet: The Twelve Tools of the Noteplan MCP Server**

The Noteplan MCP server, which works with the NotePlan app on macOS, provides twelve tools. Every tool name starts with the prefix `noteplan_`. In the order given on the plugin's Claude marketplace listing, they are:

1. `noteplan_get_notes`
2. `noteplan_manage_note`
3. `noteplan_edit_content`
4. `noteplan_paragraphs`
5. `noteplan_search`
6. `noteplan_folders`
7. `noteplan_filters`
8. `noteplan_eventkit`
9. `noteplan_memory`
10. `noteplan_ui`
11. `noteplan_plugins`
12. `noteplan_themes`

The listing gives these tools by name and describes the server's capabilities separately, in a short paragraph of prose. Two of those capabilities share vocabulary with the tool names.

**Searching.** According to the listing, the server searches across all notes in NotePlan, and it does so with both full-text and property filters. The words "search" and "filters" also appear in the tool list, in `noteplan_search` and `noteplan_filters`.

**Controlling the app.** The listing also says that the server can control plugins, themes and templates in NotePlan. Two of those three words occur in tool names, `noteplan_plugins` and `noteplan_themes`. None of the twelve names contains the word "templates", although the listing counts templates among the things that the server controls.